**Asking Claude about bots, signup spikes and suspicious visitors**

A user worried about a jump in new accounts might ask Claude, "Is this signup spike part of a coordinated operation?" To review recent automated activity, the request could be "Show me bot traffic from the last hour." Another question is "Who are my most suspicious visitors and why?", and for setup there is "Help me implement Fingerprint to protect my site." All four are the sample prompts that Fingerprint suggests for its fraud prevention connector in the Claude marketplace, the Fingerprint MCP Server.